**Q: Can I get a non-beta cloud sandbox in Claude Managed Agents by picking an older model like claude-sonnet-4-6?**

No. Cloud sandboxes in Claude Managed Agents are in beta on every model. A cloud sandbox is the isolated Linux container that a session gets when its environment has `type: cloud`, and an environment is the reusable configuration that defines that sandbox. The beta status is the same across the supported list: an agent on `claude-sonnet-4-6`, `claude-opus-4-8`, `claude-haiku-4-5-20251001` or `claude-opus-5-6` uses a beta feature when it runs in a cloud environment. Choose the model on other grounds, since switching won't change the status. Requests need the beta header `managed-agents-2026-04-01`.